**A second opinion in the middle of a task**

A data-migration product has an agent that moves customer schemas between databases. When it gets stuck, an engineer copies the transcript to another model and pastes the suggestions back.

Claude Managed Agents (beta) replaces that routine with an advisor: a model that the session's primary thread, where the main agent works, can consult mid-turn for strategic guidance. Typical uses are planning an approach, getting past an obstacle, and reviewing work before finishing.

The `advisor` setting lives in the agent's `multiagent` block and is off by default. Its enabled form has exactly two fields, `type` and `model`:

```json
{
  "multiagent": {
    "type": "multiagent_20261001",
    "advisor": { "type": "enabled", "model": "claude-opus-5-6" }
  }
}
```

Advisor models are not available on Amazon Bedrock, where the block takes only the `coordinator` type.